For months, an agent at an escape-room booking company only read the code and wrote weekly summaries. Now the team wants it to fix what it finds and send the changes back, reusing the GitHub token from the summarizing days.

Whether that works in Claude Managed Agents depends on the token's permission level. The repository is mounted as a `github_repository` resource whose `authorization_token` is a GitHub Personal Access Token (PAT). For fine-grained PATs there are two levels:

- `Contents: Read` allows cloning only.
- `Contents: Read and write` allows pushing changes and creating pull requests.

If the old token has `Contents: Read`, it suited the summaries but cannot push. The new job needs a token with `Contents: Read and write`. Generating pull requests also requires GitHub MCP server access, because the mounted repository gives filesystem and git access only.